**Reciprocal rank fusion as a merging technique**

Reciprocal rank fusion (RRF) normalizes and combines the rankings produced by different search methods so that they can be merged fairly. Claude Academy's Building with the Claude API course uses it in a retrieval-augmented generation (RAG) pipeline to join semantic search results, which come from vector embeddings, with lexical search results, which come from BM25. Simply concatenating the two result lists does not work, because vector search and BM25 each use a different scoring system.